Two outcomes are valid when train transcripts of a Claude-powered app are studied for the next hill-climbing round. One is a unified diff whose hunks all address the behavior that most frequently hurts the target metric, identified by contrasting the worst cases with a couple of the best. The other is a report that fixing the behavior completely would still fall within the eval's noise floor, with no diff offered. Producing one of these is the job of the analyzer subagent.